A problem chased for seven years was finally solved, and the person who solved it said that neither he nor the model could solve it without the other. He offered the case in support of a broader view: doing what wasn't possible before is the real payoff of working with Claude. The speaker was Shopify CTO Mikhail Parakhin, interviewed on Office Hours with Boris Cherny, a series on claude.com.